An IT administrator at a publishing group manages a parent organization with several linked organizations beneath it. His key was created in one of them, yet he wants Terraform to read a plugin marketplace in a different one. The `organization_id` argument of the `anthropic_beta_plugin_marketplace` data source, part of the Anthropic Terraform provider (public beta), covers this case. It works for a `read:org_audit` or `read:compliance_org_data` key that was created for all of a parent organization's linked organizations. With such a key, he names a child organization of that parent, and the data source reads it instead of the organization the key was created in.

```hcl
data "anthropic_beta_plugin_marketplace" "child" {
  marketplace_id  = var.marketplace_id
  organization_id = var.child_organization_id
}
```

The value must be the child's UUID or its `org_`-prefixed ID. Anything that is neither returns a 400.